The MCP Enterprise Interest Group, part of the Model Context Protocol community, is led by two facilitators. Its charter, first filed on 2026-04-13, names Raghu Chandra (Independent, GitHub @raghu-chandra-mcp) and Yannj_Fr (MCPApps Builders, GitHub @yannj-fr) in that role. Each facilitator serves a term of 6 months.